**Q: "Customer-managed encryption key is disabled or revoked. Re-enable the key to restore access." What order should I debug this in?**

That message belongs to `cmek_key_disabled`, a 400 error for customer-managed encryption keys (CMEK) on Claude Platform. It means your key management service refused Anthropic's call, which has more possible causes than the wording suggests. Work through them in this sequence:

1. The key is disabled.
2. Anthropic's access to the key was removed. The setup page for your provider shows the access Anthropic needs.
3. On AWS KMS, the key policy lists workspaces but omits this one.
4. On AWS KMS, an IP condition blocks Anthropic's outbound IP addresses.

The first two apply to any provider, while the last two are specific to AWS KMS. Fixing whichever cause you find is what restores access.